`slack_channel` is one of six settings levels, the places a setting's value can come from, in the Anthropic Terraform provider's `anthropic_beta_claude_tag_slack_workspaces` data source. Under both `items.sources.guest_policy` and `items.sources.instructions` it has a single field, the read-only string `slack_channel_id`. That string is the channel's identifier, and it starts with `slch_`. The schema paths are:

```
items.sources.guest_policy.slack_channel.slack_channel_id
items.sources.instructions.slack_channel.slack_channel_id
```